The clinical-trial-protocol skill, in the anthropics/healthcare GitHub repository, generates clinical trial protocols for devices or drugs through a series of steps. Each step is defined in its own instruction file, called a subskill. When a step fails or returns an error, the skill tells Claude to display the error message from that subskill and then ask the user:

```
Retry step? (Yes/No)
```

Answering Yes re-runs the step. Answering No saves the current state and exits the orchestrator, the top-level workflow that runs the steps.